After each round of prompt changes to a Claude-based email triage assistant, the product lead asks which version is ahead and why. The developer has been answering in a side document that drifts out of date.

The hillclimb eval report format holds this answer next to the scores. In `state.json` (schema v2), from which the renderer builds `report.html`, the optional `summary` object has two relevant fields. `summary.narrative` is a model-authored running executive summary in markdown. It is rewritten after every round and finalized as a 4-part summary. `summary.best_variant` holds a variant id, matching an entry in `variants` such as `baseline` or `v1`. An excerpt mid-project might be:

```json
{
  "summary": {
    "narrative": "**v1** leads the baseline so far.",
    "best_variant": "v1"
  }
}
```

Both fields are optional and can be omitted.